`client.Beta.Messages.New` is the Claude Go SDK method through which server-side refusal fallback is used, since the feature is in beta. The request lists `anthropic.AnthropicBetaServerSideFallback2026_07_01` among its betas and names a fallback model in `Fallbacks`. If Claude Fable 5.2 (`claude-fable-5-2`) then issues a policy decline, the fallback model re-serves the request inside that same call. Documented platform support is limited to the Claude API and Claude Models on Google Cloud (Anthropic managed).

```go
Betas: []anthropic.AnthropicBeta{anthropic.AnthropicBetaServerSideFallback2026_07_01},
```